**The word "resources" keeps showing up around Claude Managed Agents sessions. Does it mean CPU and RAM limits?**

No. In Claude Managed Agents, resources are things attached to a session, and there are three kinds: files, repos and memory stores. They are attached when the session starts up.

A code-review session, for example, might have a repo attached as a resource, while a data-cleanup session might have a few files attached. Resources belong to the session, alongside its vault IDs (references to MCP credentials) and its conversation (the event stream in and out). Decide which files, repos or memory stores a run needs before you start the session.